A ski resort's app labels each slope report `open`, `closed` or `icy`. One backend runs an older Claude model and another runs a newer one. On the older backend a report arrives as `Icy`, the exact string comparison fails, and the warning icon never shows.

The label list is an enum, a schema's fixed set of allowed values. In structured outputs on Claude Platform, some causes of trouble differ on Claude 5.5 and earlier models, and enum values with different capitalization are one example. Debugging should begin by checking which model served the request. This developer then makes the app's comparison ignore case.

Other guidance also depends on the generation. For overly complex schemas, Claude 5.5 and earlier models call for reducing optional parameters. On models later than Claude 5.5, the stop reason `schema_enforcement_failed` can signal the rare response that doesn't match its schema.